To find the official Claude Code language server (LSP) plugin for a language, start from the language. Java maps to jdtls-lsp, C/C++ to clangd-lsp, Rust to rust-analyzer-lsp, Go to gopls-lsp and Python to pyright-lsp. TypeScript/JavaScript uses typescript-lsp and C# uses csharp-lsp, while Kotlin, Swift, PHP and Lua map to kotlin-lsp, swift-lsp, php-lsp and lua-lsp. These eleven plugins make up the language server table in the plugins reference of the claude-automation-recommender skill.